**A nightly job that passed when it should have failed**

Every night, Lucia's build server runs Claude Code without a person present, using `claude -p` and a custom command that gathers data with a shell command to build its prompt. One week that shell command broke, yet the job stayed green. She began searching the output text for signs of failure.

The exit status now tells her. Claude Code 2.1.346 (December 11, 2026) changed `claude -p` with text or JSON output to exit with status 1, not 0, when a skill or custom command can't build its prompt, such as when its shell command fails.

On 2.1.346 or later, Lucia can drop the text search for this case and let the build server fail the job on the nonzero status. Jobs that used to pass in this situation will now fail. The change was stated for text and JSON output.